A vendor of IT monitoring software is adding a "connect your Claude account" wizard that shows customers their security check results. Support needs a checklist for customers whose connection comes back empty.

The data is Security posture data in the Compliance API, and three conditions must hold for the customer's organization:

1. It is on Claude Enterprise.
2. Security posture is available to it.
3. Its parent organization has the Compliance API enabled.

The Activity Feed then records attestation (sign-off) activities, and the results endpoint returns results. A Compliance Access Key with the matching scope is needed too: `read:compliance_activities` or `read:org_audit` for the feed, and `read:compliance_org_data` or `read:org_audit` for the endpoint.

The checklist is not a guarantee. For some organizations, the endpoint returns 404 even when all three conditions hold and the Security posture page has not been turned off, so the wizard has to handle that response.